# Comparison: PowerShell and Bash tool changes in Claude Code, April 1 to 4, 2026

Claude Code runs shell commands through a Bash tool and a PowerShell tool. Early April 2026 releases changed both.

| Area | Version and date | What changed |
|---|---|---|
| `/env` | 2.1.89, April 1, 2026 | Began applying to PowerShell tool commands; it had affected only Bash before |
| PowerShell arguments on Windows | 2.1.89 | External-command arguments containing both a double-quote and whitespace started prompting instead of being auto-allowed |
| PowerShell permission checks | 2.1.90, April 1, 2026 | Hardened, including a fix for a trailing `&` background job bypass |
| DNS cache commands | 2.1.90 | `Get-DnsClientCache` and `ipconfig /displaydns` were removed from auto-allow for DNS cache privacy |
| Files viewed in Bash | 2.1.89 | `Edit` worked on files seen through `sed -n` or `cat`, with no separate `Read` call first |
| Formatters and linters | 2.1.89 | The Bash tool warned when such a command modified previously read files |
| Linux sandbox | 2.1.92, April 4, 2026 | The `apply-seccomp` helper shipped in both npm and native builds |

The Windows prompt needed both characters in the argument, and it was hardening against PowerShell 5.1 argument splitting. The 2.1.90 hardening also covered a `-ErrorAction Break` debugger hang, an archive-extraction TOCTOU (time-of-check to time-of-use) flaw, and deny-rule degradation in the parse-fail fallback. That release additionally made `.husky` a protected directory in acceptEdits mode.

On the Bash side, the formatter warning existed to prevent stale-edit errors. On Linux, shipping `apply-seccomp` restored unix-socket blocking for sandboxed commands.